**Planning Center in the Claude Marketplace**

Planning Center appears in the Claude marketplace under the tagline "Interact with your church data." The listing offers a connection between Planning Center and Claude, and it describes the purpose as interacting with ministry data through natural conversation.

Access follows the individual. Each user connects with their own Planning Center account, and the listing states the consequence directly: "Claude only sees what their Planning Center permissions allow." The data visible to Claude in a conversation is therefore bounded by the permissions of the person who made the connection.

The listing names 24 tools. Every name begins with one of two prefixes, which divides the set into two families of unequal size. Nineteen tools start with `people_`, and five start with `groups_`.

The smaller family can be given in full:

- `groups_event_attendances`
- `groups_events`
- `groups_group_types`
- `groups_memberships`
- `groups_search`

Two of these five names refer to events, one to the events themselves and one to event attendances. The remaining three refer to group types, memberships and search. With nineteen of the 24 names, the `people_` family accounts for most of what Planning Center lists for Claude.